**Q: What happens behind the scenes in Anthropic's Long-Horizon Coding Agent Demo between an issue getting approved and the feature being written?**

Three stages follow the issue poller's detection of an approved issue in anthropics/riv2025-long-horizon-coding-agent-demo. First, a workflow called the agent builder acquires a lock and invokes AWS Bedrock AgentCore. Second, the Bedrock entrypoint clones the repository and starts the Claude agent. Third, the agent builds the requested feature by following the build plan, which is the project specification kept in a `BUILD_PLAN.md` file. While it builds, the agent takes screenshots and runs tests.